**Troubleshooting: requests fail through a Claude Enterprise MCP tunnel on Docker Compose**

**Symptom.** Requests through the MCP tunnel have started to fail. The tunnel stack runs on Docker Compose with the setup token or "Your own CA" certificate option, possibly on several hosts.

**Causes to rule out.** Expiry of any of three credentials breaks requests: the connect token, the server certificate, or the certificate authority (CA).

**Check the server certificate on every host.** From the install's deployment directory, run:

```bash
sudo openssl x509 -in data/tls.crt -noout -enddate
```

Compare the output across hosts:

| What you see | What it suggests |
| --- | --- |
| The first host's date has passed or is well under 30 days away | Renewal failed. The first host is the only one that renews, using the daily schedule from setup. |
| The first host's date is healthy, but an added host's date is close or past | The new certificate may not have been copied. Added hosts don't renew, so each new certificate must be copied to them. |
| All dates are about 30 days away or more | This is consistent with working renewal but doesn't prove it. Check again when the date is under 30 days away. |

For a close or past date, see "The server certificate expired or didn't renew".

**Check the CA separately.** Server certificate renewal pays no attention to when the CA expires, so a healthy date from `openssl` does not settle the question. Look up the CA's expiry date on the tunnel's page in claude.ai.

**Check the connect token.** Its expiry date is on the same tunnel page.